**Before and after: raising `max_tokens` in a nightly Claude report script**

A scheduled Python job asks Claude Opus 5.6 for a long written report. Nobody watches it run, so its author used a non-streaming call through the Claude API Python SDK and later raised `max_tokens` to allow longer output.

```python
# Before
response = client.messages.create(
    model="claude-opus-5-6",
    max_tokens=64000,
    messages=[{"role": "user", "content": "Write the weekly sales report"}],
)
```

A large `max_tokens` without streaming can trip a guard in the SDK. When the SDK estimates that a non-streaming request will run longer than about 10 minutes, it refuses the call with `ValueError`, because idle connections drop. Three changes suppress the guard: passing `stream=True`, switching to `messages.stream()`, or explicitly overriding `timeout`.

The job needs one complete response, which makes the second option a close fit:

```python
# After
with client.messages.stream(
    model="claude-opus-5-6",
    max_tokens=64000,
    messages=[{"role": "user", "content": "Write the weekly sales report"}]
) as stream:
    response = stream.get_final_message()
```

The rewrite has no event loop. `get_final_message()` returns the whole message, and streaming supplies timeout protection, which is why this pattern is the recommended default in the Python SDK rather than a special case for chat interfaces.

Streaming does not remove every failure. An interrupted stream can leave the job with incomplete content, so the script should handle that case instead of publishing a fragment as the finished report, and it should use timeouts appropriate to how long the job may run.